# Change board minutes: four requests against the Case bucket

The board considered changes to the Amazon S3 Case bucket, where Enterprise Frontier Safeguards (beta) delivers Safety Cases (Anthropic's requests to investigate messages), Safety Notices and Transcripts of the messages.

**1. Edit a lifecycle rule so that Safety Cases live longer. Rejected, with an alternative.** Lifecycle rules shouldn't be edited directly: a bucket that lacks a required rule, or gains an expiry rule, fails **Test setup** or a later check. Cases, notices and responses expire after 2,555 days by default, and the supported way to extend that is `ReviewExpiryDays` (CloudFormation) or `review_expiry_days` (Terraform) when deploying the setup file. One of those files that expires or is replaced or deleted remains as a noncurrent version for up to the same number of days. Transcripts expire after up to 30 days and must be copied elsewhere if they're needed longer.

**2. Change the bucket's notification settings to page the team. Rejected.** Anthropic doesn't recommend it, and the setup file asks that the deployed configuration stay unchanged apart from `ReviewExpiryDays`.

**3. Alert through AWS CloudTrail. Approved.** Turning on data events for `review-cases/` and `review-notices/`, then matching `PutObject` and `CompleteMultipartUpload` in an Amazon EventBridge rule, leaves the bucket untouched. The handler must read `status` in the file, because Anthropic can overwrite a case file, for example at closing, and the rule then matches it again.

**4. Give reviewers unconditioned `s3:ListBucket`. Returned for revision.** Listing should carry an `s3:prefix` condition, since parts of `transcripts/` outside `transcripts/flagged/` can hold requests that lead to no Safety Case. The rest of the request stands: `s3:GetObject` on the prefix and `kms:Decrypt` on the bucket's key for reading, plus `s3:PutObject` on `review-responses/*` and `kms:GenerateDataKey` on the key for writing responses.